Compliance API endpoints all sit under the path `/v1/compliance/*`, and each request takes the `anthropic-version` header, with a value such as `2026-10-21`. An organization that holds a Compliance Access Key or an Admin API key sends its requests to `https://api.anthropic.com` and places the key in the `x-api-key` header.

```bash
curl --fail-with-body -sS \
  "https://api.anthropic.com/v1/compliance/activities?limit=1" \
  -H "x-api-key: $ANTHROPIC_COMPLIANCE_ACCESS_KEY" \
  -H "anthropic-version: 2026-10-21"
```